A seventh-grade teacher asks Claude for a lesson on analyzing a poem and wonders why no long report of lookup results appears in the chat before the draft. That silence is intended. The `k12-lesson-plan-creation` skill, in Anthropic's k12-teacher-skills repository, has a reference file named `learning-commons-kg.md` that sets out how Claude uses the Learning Commons Knowledge Graph, a connector that provides academic standards for all 50 states. For English Language Arts and Science lessons, the file tells Claude to make the Knowledge Graph calls in sequence before drafting, extract only what is specified, and move directly on. It treats skipping the calls when the Knowledge Graph is connected as a critical failure. What the calls find reaches the chat only through the draft's one-line read-back of the standard, never as a results summary.